"What time is it?" was the first thing a bakery owner typed into the ordering assistant that his nephew was building with Claude on Vertex AI. The nephew realized the assistant had no clock to read, and he assumed that fixing this would require some special kind of component.

What he needs is a tool function, which is a plain Python function. It gets executed automatically when Claude determines that it needs extra information to complete a task. With a date/time tool in place, a user asking "What time is it?" leads Claude to call that tool and get the current time. The nephew writes ordinary Python that returns the present date and time, then describes it to Claude with a JSON schema and integrates it into the chat system so that Claude can call it.